Being linked in the Verification Portal isn't enough for a Claude organization to be covered when a sibling organization on the Claude API accepts the Platform Zero Data Retention terms. A HIPAA-ready organization is left out. So is one that doesn't have the right setting, and if the organization runs on a cloud platform, the company has its Anthropic account team check that setting. The value it needs is **Customer use**.